**Which environment variables does my Kubernetes pod need to call the Claude API through Workload Identity Federation?**

Five variables go in the pod spec. Workload Identity Federation (WIF) exchanges the pod's projected service account token for an Anthropic access token, and `ANTHROPIC_IDENTITY_TOKEN_FILE` holds the path where that projected token is mounted. The others identify the federation rule, organization, Anthropic service account and workspace:

```yaml
env:
  - name: ANTHROPIC_IDENTITY_TOKEN_FILE
    value: /var/run/secrets/anthropic.com/token
  - name: ANTHROPIC_FEDERATION_RULE_ID
    value: fdrl_...
  - name: ANTHROPIC_ORGANIZATION_ID
    value: 00000000-0000-0000-0000-000000000000
  - name: ANTHROPIC_SERVICE_ACCOUNT_ID
    value: svac_...
  - name: ANTHROPIC_WORKSPACE_ID
    value: wrkspc_...
```

`ANTHROPIC_WORKSPACE_ID` is required when the federation rule covers multiple workspaces.